Code-based trimming of fetched pages, called dynamic filtering, is what keeps Claude's web fetch versions from `web_fetch_20260209` onward outside Legacy ZDR and EFS ZDR (zero data retention arrangements) by default. The feature can be turned off on the tool definition in a Messages API request. This Python example does so for `web_fetch_20260309`:

```python
client = anthropic.Anthropic()

response = client.messages.create(
    model="claude-opus-5-6",
    max_tokens=4096,
    messages=[{"role": "user", "content": "Summarize https://example.com/article"}],
    tools=[
        {
            "type": "web_fetch_20260309",
            "name": "web_fetch",
            "allowed_callers": ["direct"],
        }
    ],
)
```

The off switch is the property `allowed_callers` with the value `["direct"]`.